# Troubleshooting: a `/loop` or scheduled task in Claude Code stopped firing

These checks apply to session-scoped scheduled tasks, the prompts that `/loop` or Claude's `CronCreate` tool schedule inside a Claude Code session.

**The terminal was closed.** Tasks fire only while Claude Code is running and idle, so closing the terminal or letting the session exit ends their runs. To keep going without a terminal, background the session, which carries `/loop` tasks over to a background session.

**Several intervals passed but only one run happened.** That is expected. When a task comes due while Claude is occupied with a long-running request, it fires a single time once Claude is idle, rather than once for each missed interval. Runs missed while the session wasn't running aren't replayed after a resume either.

**The transcript says a wakeup won't fire.** This concerns a self-paced loop, one where Claude picks the interval each iteration, in a background session. If the next wakeup came due while the session's process wasn't running, for example after a crash, the loop stops, and the notice appears when the process starts again. Reply to the session and ask Claude to keep the loop running.

**A recurring task vanished after about a month.** Recurring tasks expire 30 days after creation (7 days for tasks created before v2.1.330). In a session that is still running, the task runs one final time and deletes itself. Cancel and recreate it before that point, or move it to a cloud scheduled task or Desktop scheduled task.

**Nothing fires and `/loop` is unavailable.** Look for this in your environment:

```text
CLAUDE_CODE_DISABLE_CRON=1
```

It switches off the whole scheduler: `CronCreate` and `/loop` go away and existing tasks stop firing. `CronList` and `CronDelete` remain available while the project's `.claude/scheduled_tasks.json` file holds tasks, so Claude can still list or cancel those.